**Enterprise admin here. I can't find any Claude for PowerPoint activity in our audit logs. Does that mean the Compliance API misses it as well?**

No. Enterprise audit logs and the Compliance API are separate features, and they treat the add-in differently. Claude for PowerPoint activity is not included in Enterprise audit logs, so its absence there is expected. For Enterprise organizations that have the Compliance API enabled, Claude for PowerPoint sessions are included in the Compliance API. That coverage needs no additional setup, and the same Compliance Access Keys apply.